**Q: One team here builds on Microsoft Foundry, another on Google Cloud, a third on AWS. Could all of them get Claude Opus 5 at launch?**

Yes, each of those teams had a route to the model. When Claude Opus 5 (`claude-opus-5`) launched on July 24, 2026, it was available on five platforms:

- the Claude API
- Claude in Microsoft Foundry
- Claude Models on Google Cloud (Google managed)
- Claude Platform on AWS
- Claude in Amazon Bedrock

Your AWS team should notice that two of the entries concern them. Claude Platform on AWS and Claude in Amazon Bedrock are listed as separate offerings, and Claude Opus 5 was offered on both from that date.